The `initial_events` parameter merges session creation and the first send into one Claude Managed Agents request. Events in the array are sent at creation and processed in list order. Only `user.message` and `user.define_outcome` events are accepted, up to 50. A non-empty array creates the session directly in `running`, while an empty one equals omitting this optional field.

```python
session = client.beta.sessions.create(
    agent=AGENT_ID,
    environment_id=ENVIRONMENT_ID,
    initial_events=[
        {"type": "user.message", "content": [{"type": "text", "text": "Review the auth module."}]},
    ],
)
```